**Q: Enginy plugin for Claude: which host does it connect to?**

It connects to `openapi.enginy.ai`. The Enginy plugin, which its Claude marketplace listing describes as a tool for finding B2B prospects, enriching contacts and previewing personalized campaigns, includes one connector. That connector carries the same name as the plugin, Enginy, and the listing shows it with the note "Connects to openapi.enginy.ai". It appears under "What's included", alongside the plugin's six skills, such as `build-targeted-lead-list` for finding prospects and `campaign-performance-analyzer` for reviewing Enginy campaign data.